# How to Create and Populate a Workspace with the Anthropic Go SDK

These steps use the Anthropic Go SDK to create a workspace, add a user and a service account, and read back the results. The snippets assume that `client` and `ctx` exist, that `workspaceID` holds the new workspace's ID, and that each params variable has been filled in.

**1. Create the workspace.** Pass an `anthropic.OrganizationWorkspaceNewParams` value to `New`, which sends POST /v1/organizations/workspaces. `Get` fetches the workspace later through GET /v1/organizations/workspaces/{workspace_id}. The return type in both cases is `(*anthropic.Workspace, error)`.

```go
created, err := client.Organization.Workspaces.New(ctx, newParams)
fetched, err := client.Organization.Workspaces.Get(ctx, workspaceID)
```

**2. Add a member.** `Members.Add` takes the workspace ID and an `anthropic.OrganizationWorkspaceMemberAddParams` body. It sends POST /v1/organizations/workspaces/{workspace_id}/members and returns `*anthropic.WorkspaceMember`.

```go
member, err := client.Organization.Workspaces.Members.Add(ctx, workspaceID, memberAddParams)
```

**3. Add a service account.** Service accounts have their own sub-service. `ServiceAccounts.Add` takes the workspace ID and an `anthropic.OrganizationWorkspaceServiceAccountAddParams` body, sends POST /v1/organizations/workspaces/{workspace_id}/service_accounts, and returns `*anthropic.ServiceAccountWorkspaceMember`.

```go
account, err := client.Organization.Workspaces.ServiceAccounts.Add(ctx, workspaceID, accountAddParams)
```

**4. List what was added.** Each `List` method sends GET to the path that its `Add` counterpart posts to. The member list uses `anthropic.OrganizationWorkspaceMemberListParams` and returns `*pagination.Page[anthropic.WorkspaceMember]`. The service account list uses `anthropic.OrganizationWorkspaceServiceAccountListParams` and returns a different container, `*pagination.PageCursor[anthropic.ServiceAccountWorkspaceMember]`.

```go
members, err := client.Organization.Workspaces.Members.List(ctx, workspaceID, memberListParams)
accounts, err := client.Organization.Workspaces.ServiceAccounts.List(ctx, workspaceID, accountListParams)
```